**Checklist before shipping the Go session tool runner (Claude Managed Agents, beta)**

The session tool runner is the part of the Go SDK that executes allowed custom tool calls for a Managed Agents session, returns their results and reconnects. Compare your setup with this code, where `runTests` is a custom tool and `runCtx` is a cancellable context that your own event loop cancels when it returns.

```go
runner := client.Beta.Sessions.Events.NewToolRunner(runCtx, session.ID, anthropic.SessionToolRunnerOptions{
    Tools:   []anthropic.BetaTool{runTests},
    MaxIdle: anthropic.Ptr(time.Duration(0)),
})
defer runner.Close()
for _, err := range runner.All() {
    if err != nil && !errors.Is(err, anthropic.ErrSessionTerminated) {
        panic(err)
    }
}
```

1. **SDK version.** The module `github.com/anthropics/anthropic-sdk-go/v2` is at its latest release. Older runners can execute a tool call after it was denied.
2. **Construction and cleanup.** `NewToolRunner` receives a context, the session ID and an `anthropic.SessionToolRunnerOptions` value, and `defer runner.Close()` follows it.
3. **Tool definitions.** `Tools` is a `[]anthropic.BetaTool`. Every entry comes from `toolrunner.NewBetaToolFromJSONSchema` and carries the same name that the tool has on the agent.
4. **Idle behavior.** If the runner should have no idle timeout, `MaxIdle` is a pointer to a zero duration, written `anthropic.Ptr(time.Duration(0))`.
5. **Error handling.** The program ranges over `runner.All()` to drive the runner. `anthropic.ErrSessionTerminated`, matched with `errors.Is`, is let through, and every other non-nil error is fatal.
6. **Companion loop.** A separate event loop is running, because the runner neither sends confirmations nor surfaces the agent's messages.